# Choosing how to judge output quality during Claude API cost work

Each cost change on the Claude API needs some check on quality, and the check available limits what can be applied. *Free wins* (prompt caching, token hygiene) leave quality alone. *Tradeoffs* (effort, budgets, model choice) spend intelligence to save money.

When building a minimal eval, take the cheapest method that suits the workload:

| Workload has | Judge each output with |
|---|---|
| Known correct answers | A diff against golden answers |
| Machine-checkable results | An automated checker: tests pass, JSON validates, required fields present |
| Qualities a person can assess | A short rubric that a person scores |
| Nothing cheaper | A model-graded judge, counted as extra API spend |

Two situations fall outside the table.

**The eval exists but misses the path being changed.** Results from other paths validate nothing here. A free win may go ahead with cost as the only measurement, labeled that way. A tradeoff on this path is written up as a proposal and left unapplied.

**No outcome check can be provided at all.** Free wins are again measured on cost only, and someone can read a few real answers from before and after to approve them. That approval never extends to a tradeoff, which stays on the proposal list. If the open question is effort, run the sweep in cost-only mode: identical configurations, no pass-rate column, and for every task the answers from each effort setting placed side by side for human judgment. The report should say which mode ran, and no grader should be invented to supply the missing scores.